**Minimal config for a research bot that searches and reads pages**

*Hackathon tonight. I want Claude to find articles and then actually open them. What's the shortest setup, and which beta header do I send?*

Send no beta header. Two server-side tools in the Claude API request cover both jobs: web search finds results, and web fetch retrieves page content.

```json
{
  "tools": [
    { "type": "web_search_20260318", "name": "web_search" },
    { "type": "web_fetch_20260318", "name": "web_fetch" }
  ]
}
```

On Claude 4.6 and later models, these two versions also apply dynamic filtering automatically: Claude writes and runs code that filters search results before they enter the context window. That needs no further setup.